Conversation history needs an edit after a streaming refusal, the case where a safety classifier stops a Claude response mid-stream. The declined turn influences everything that follows it: for as long as it remains among the messages, further requests to the same Claude model continue to be refused. The app should delete that turn before it sends the next request. In Python, with the user's turn as the last item in a `messages` list, this is one call:

```python
if response.stop_reason == "refusal":
    messages.pop()
```